Wen asked Claude Code to find the old commit that introduced a bug in her robotics firmware, but the session's checkout held only recent history. Her workaround has been to open every session by fetching the rest by hand.

Her sessions run on a self-hosted runner (public beta on Team and Enterprise plans), which makes fresh clones with a git fetch depth of `50` by default. The environment-only setting `CLAUDE_RUNNER_FETCH_DEPTH` changes that. It accepts a positive integer for a different depth, or `full` or `0` for a complete fetch:

```bash
export CLAUDE_RUNNER_FETCH_DEPTH=full
```

If a few hundred commits are enough, a value such as `500` also works. Whoever operates the runner sets the variable in its environment, since no CLI flag exists for it. The value is the depth for fresh clones.